Putting the old values back is the only way for a self-hosted Claude Managed Agents server to find vault credential secrets again after its secret manager settings have changed. Three kinds of edit hide secrets written earlier:

- Deleting the whole settings block.
- Aiming `address` at a different HashiCorp Vault.
- Altering `type`, `prefix`, `region`, `project`, `vault_url`, or either optional HashiCorp Vault setting, `mount` and `namespace`.

Settle these values a single time, when you first write the block they all live in, the `secret_store` section.